A cautious database administrator has been handed an untouched legacy workspace. She does not know what to type first, and she hesitates to click any button that might start work without her consent.

The **Next** section of the code-modernization plugin's live progress pane (early access in Claude Code) shows one command along with the reason it comes next. Its **put in prompt** button types that command into the prompt box but never runs it; a person presses Enter. In a workspace nobody has started, like hers, the next step is the plugin's front door, which asks what she wants to do and gives the first step:

```
/code-modernization:modernize <name>
```

While the brief is unsigned, the button is **sign the brief** instead.